When you'd rather read a review finding or a reviewer's comment before Claude does anything about it, say so in the Claude Code session. An example wording is "From now on, don't push code changes or reply to reviewers without asking me first. Show me the review findings and wait." The time to send it is during the review that `/ship` runs. Treat it as something you've asked of Claude, because nothing in Claude Code enforces it.